A request that uploads a new skill version to the Claude API can carry a version string, an array of beta values and a workspace ID in its headers. The version string, such as `2026-10-21`, goes in `anthropic-version`. AnthropicBeta values go in the `anthropic-beta` array, and the workspace ID string goes in `anthropic-workspace-id`. All three are optional headers of the beta Create Skill Version method, `POST /v1/skills/{skill_id}/versions`.